A new research team at Lena's biotech company got its own workspace in the Anthropic organization, and an old project's workspace is winding down. Lena needs to attach the new one to the place where telemetry is sent and detach the old one. Her first try passed both IDs by position and failed.

The beta methods in the Anthropic Python SDK are `client.beta.organization.telemetry_destinations.workspaces.add(workspace_id, *, destination_id)` and `remove(workspace_id, *, destination_id)`. In both, `workspace_id` comes first and `destination_id` is keyword-only. `add` sends POST /v1/organizations/telemetry_destinations/{destination_id}/workspaces/{workspace_id} and returns a `BetaTelemetryDestinationWorkspace`. `remove` sends DELETE to the same path and returns a `BetaDeletedTelemetryDestinationWorkspace`.

```python
# client is an Anthropic Python SDK client
workspaces = client.beta.organization.telemetry_destinations.workspaces
workspaces.add(new_workspace_id, destination_id=destination_id)
workspaces.remove(old_workspace_id, destination_id=destination_id)
```